**Q: Setup for Zoom immersive mode. What do I import, and what goes in the config call?**

The quick start in the immersive-mode guide of the Zoom plugin (in Anthropic's knowledge-work-plugins repository) imports `zoomSdk` from `@zoom/appssdk` and calls `zoomSdk.config()` with `version: '0.16'`. Its capability list includes the Layers API methods for running and closing the rendering context and for drawing and clearing participants, images and the webview. It also names capabilities for the running context, participant data, messaging, app invitations and the rendered app opening.

```javascript
import zoomSdk from '@zoom/appssdk';

await zoomSdk.config({
  capabilities: [
    'getRunningContext',
    'runRenderingContext', 'closeRenderingContext',
    'drawParticipant', 'clearParticipant',
    'drawImage', 'clearImage',
    'drawWebView', 'clearWebView',
    'getMeetingParticipants', 'onParticipantChange',
    'postMessage', 'onMessage',
    'sendAppInvitationToAllParticipants',
    'onRenderedAppOpened'
  ],
  version: '0.16'
});
```